**Cleanup question. After rotating our own CA on Kubernetes, I see several Secrets in the namespace. Which can go? (Claude Enterprise MCP tunnel, Helm, two clusters.)**

Two kinds can go and two must stay. Deleting them is the final step of replacing a certificate authority (CA) whose certificate and key you supplied, so do it after an Owner has revoked the old CA.

Delete these:

- The old CA's Secret, whose name you recorded from `certificates.caSecret` before changing that value
- Any new CA Secret that went unused because you repeated a step

Keep these:

- The `mcp-tunnel` Secret
- The Secret that `certificates.caSecret` names now

Repeat the cleanup in both clusters, since the step applies to each one.